# Worked example: reading an MCP Inspector session-churn run

A developer wants to know how an HTTP MCP server copes when clients keep opening and closing sessions. The MCP Inspector's `--load-churn` mode, available for HTTP and SSE servers, makes each worker connect, call, disconnect and repeat. The developer runs:

```bash
mcp-inspector --cli https://example.com/mcp --method tools/call --tool-name search \
  --tool-arg query=mcp --load --load-concurrency 20 --load-duration 30 \
  --load-churn --load-churn-calls 5
```

Twenty workers run for 30 seconds, and every session carries 5 calls before it is replaced.

**First reading: where the handshake cost is.** Call latency does not include connecting. The developer looks at the summary's `churn` block, which holds `opened`, `failed`, `closeFailed`, `connectMs` (with the handshake included) and the connect `errorMessages`. Open loop (`--load-open-loop`) is the exception: it times each call from its scheduled start, so the connect falls inside the call's latency.

**Second reading: a run that ends almost at once.** On another attempt the server refuses every session, and the run stops after about a second instead of 30. A session that fails to open is not a call error, yet it counts toward the early stop, the safeguard that ends a run when failures keep coming. The connect `errorMessages` in the `churn` block show why the sessions were refused.

**Third reading: adding a rate.** The developer then adds `--load-rate` and sees `droppedSlots` rise. Under churn, the rate paces a session's turn with the connect included, so a slow handshake moves calls off the even grid. Slots lost to connects that failed or arrived late are counted in `droppedSlots`.